**Q: How does social-content-engine pace Canva generation to avoid rate limiting?**

It works one calendar row at a time. At Step 6 of the social-content-engine skill, part of Anthropic's small-business plugin, Claude fires the 3 candidate designs for a row in parallel, pauses 30 seconds, then moves to the next row and repeats. The skill's gotchas file puts this pace at about 12 designs per minute, well under the quota, which it gives as 100 Canva API requests per minute per token. Its bad example fires 4 candidates × 8 rows in parallel, about 160 API calls in 90 seconds, and hits `RATE_LIMIT_EXCEEDED` on post 5.